**Checking that a newly written helper works**

A computer science student, Femi, has just saved `~/.claude/skills/summarize-changes/SKILL.md`, a Claude Code skill whose description says it summarizes uncommitted changes and flags anything risky. He wants proof that it runs before relying on it for a group project.

The test needs something to summarize. Femi opens a git project, makes a small edit to any file and starts Claude Code by running `claude`. From there he can try the skill two ways.

To let Claude invoke it automatically, he asks something that matches the description:

```text
What did I change?
```

To invoke it directly, he types the skill name:

```text
/summarize-changes
```

Either way, Claude should respond with a short summary of the edit and a list of risks.